The directory is where Claude users look for more connectors, the links that give Claude access to outside tools such as research databases. Claude Academy's literature review workflow relies on connecting PubMed, which lets Claude search the full PubMed database. For a review that needs databases beyond PubMed, the recommended step is to check the directory for additional connectors and so expand the research infrastructure available to Claude.